Getting from a company name to a finished one-page preview of its quarterly earnings takes five steps in Anthropic's anthropics/financial-services repository. Claude first gathers context, then builds a framework of key metrics, runs a scenario analysis, draws up a checklist of catalysts (the things that will determine how the stock reacts), and finally produces the output. This sequence is the workflow defined by earnings-preview, a skill packaged with the earnings-reviewer agent plugin.